**Spy Brands and the empty search result**

Spy Brands is the competitor ad library that the QuickDesign command-line tool can query. Its contents are curated, so plenty of brands are absent from it. A search for a brand that has not been indexed yet comes back as an empty list:

```bash
quickdesign spy brands --search "<X>"
# returns []
```

Before v0.6.0 of the QuickDesign CLI, that result ended the matter. The CLI now has an add path, `quickdesign spy add`, and the QuickDesign skill in the claude-plugins-community repository carries a reference rule telling Claude how to use it. The rule has three stages. Claude first confirms through AskUserQuestion, the tool for putting a choice to the user, that the brand should be added. It then resolves the brand's Facebook page, trying a homepage scrape, then a web search, and finally asking the user. Last, it runs `quickdesign spy add <fb-input>` to register the brand.

That final command does three jobs in a single call. QuickDesign's BFF, the backend service that handles the request, inserts the brand's row, has an LLM assign a category, and triggers an initial scrape of Meta Ad Library that takes about 10 seconds.

The confirmation stage is mandatory. The skill forbids auto-adding and gives its reasons: `spy add` is a paid, auth-only endpoint with no rate limit, each add hits Meta Ad Library and writes a row to a public database, and a brand added by mistake has to be cleaned up by hand until `spy remove` ships.